The cost dashboard and latency alerts of a résumé-feedback product were calibrated on Claude Fable 5, and so were its effort level and system prompt. The code now points at `claude-fable-5-2`, the breaking changes are handled, and the developer wonders whether anything is left.

Three tasks remain when migrating from Claude Fable 5 to Claude Fable 5.2:

- Re-run the effort sweep, a comparison of effort levels, on the product's own evals. Effort controls how deeply Claude Fable 5.2 thinks. All five levels are supported, and the default is `high`.
- Re-baseline cost and latency. Prices changed: input is $8 USD and output $40 USD per million tokens, down from $10 and $50.
- Review the system prompts, skills and other instructions carried over, since they were designed for earlier models.